**Reference: the seven tools of Order by Cash App**

The Claude marketplace listing for the Order by Cash App plugin names seven tools. In the order shown, they are:

1. `discover-nearby-restaurants`
2. `get-multiple-menus`
3. `get-restaurant-ordering-view`
4. `get-single-menu-view`
5. `get-single-menu`
6. `create-cart`
7. `app_create-cart`

Sorted by the words in their names, the tools fall into a few groups. One begins with "discover" and refers to nearby restaurants. Three mention menus: `get-multiple-menus`, `get-single-menu` and `get-single-menu-view`. Two mention a cart: `create-cart` and `app_create-cart`, the second being the only name with an underscore and an `app_` prefix. Two end in "view": `get-restaurant-ordering-view` and `get-single-menu-view`, the latter of which also belongs to the menu group.

These tools appear beside the listing's description of what a user can do with the plugin, which is to discover nearby restaurants, compare menus, customize an order and check out without leaving the Claude conversation. That description also mentions an interactive ordering view that opens directly in the chat. The view is conditional: it opens on clients, meaning the applications used to reach Claude, that support it.